"Why can't my script edit this login?" reached a ski resort's platform team often enough that they wrote a checklist for it.

The scripts call the Claude Tag API, a beta for Claude Enterprise organizations only, and the stubborn logins are Bundle credentials whose `read_only` field is `true`. Three conditions produce that value, so the checklist asks three questions:

1. Is `auth.type` outside the four types that the API can add, which are `bearer`, `basic`, `gcp_service_account_key` and `oauth2_jwt_bearer`?
2. Does the credential have a setting that the API lacks, such as a limit on HTTP methods?
3. Is Claude unable to use it because it's waiting for approval or isn't enabled in claude.ai?

The API response answers the first question directly. In all three cases, the credential is changed or deleted by a person in claude.ai.